"Let me know immediately when boss sends urgent emails" is the kind of plain-language request that the email-agent demo (anthropics/claude-agent-sdk-demos) turns into a listener, meaning an event-driven script. The result is a TypeScript file with two exports, a `config` object and a `handler` function, saved in the listeners directory:

```
agent/custom_scripts/listeners/boss-urgent.ts
```

According to the demo's Listeners specification, the agent produces that file itself, and the tool it uses to do so is the Write tool.